The platform group behind an airline crew-rostering product describes its networks and databases in Terraform, a tool that manages systems from configuration files. Edits to Claude's behavior in Slack skip that process entirely, and the group wants a preview before any such edit lands.

Both conditions for managing Claude Tag with Terraform hold here: the other configuration is already in Terraform, and the group wants to review a plan before Claude's settings change in Slack. The `anthropic_beta_claude_tag_*` resources in Anthropic's Terraform provider call the Claude Tag API, so a change to Claude's Slack behavior gets the same review as an infrastructure change.

A group that runs its own pipeline should choose differently and sync settings from version control with the Claude Tag API. Either route depends on that API, which is a beta for Claude Enterprise organizations only.